Halfway through connecting Claude to a tile manufacturer's kiln-scheduling tools, a developer considers adding the internal wiki and an unauthenticated test server as well, since both are nearby. Neither belongs among the routes of a Claude Enterprise MCP tunnel, the list of servers that the tunnel's proxy sends requests to.

Two kinds of destination are appropriate. The first is an MCP server that requires OAuth. The second is that server's authorization server, and only when sign-in needs it. An authorization server needs its own route in two cases: it's located inside your network, or its source-IP allowlist blocks Anthropic. The route lets OAuth sign-in go through the tunnel.

The manufacturer's authorization server runs inside the company network, so the developer ends up with two routes: the OAuth-protected kiln-scheduling server and its authorization server.